Marcus teaches bread baking to a live online audience and runs each show with his sister helping. Viewers want to ask questions, people come and go constantly, and he wants his own Android app to keep the show orderly and the grid of faces current.

His needs match the creator live session app, one of five Android scenarios for the Zoom Video SDK described in the Zoom plugin's `video-sdk` skill. The Zoom plugin is a partner-built Claude plugin in Anthropic's `knowledge-work-plugins` repository on GitHub. The scenario has two parts. First, the app provides host and co-host moderation controls with a hand-raise queue, so Marcus as host and his sister as co-host can both moderate while viewers line up for a turn. Second, participant tiles, the on-screen boxes that represent the people in the session, update in an event-driven way, changing in response to events.